# Forwarding in Claude Desktop SSH sessions

An SSH session in Claude Desktop runs Claude Code on a remote machine. On its connection to that machine, Desktop keeps these SSH settings off, whatever the user's SSH config sets:

- `ForwardAgent`
- `ForwardX11`
- `LocalForward`
- `RemoteForward`
- `DynamicForward`
- `Tunnel`
- `GSSAPIDelegateCredentials`

Starting with Claude Desktop v4.16336.0, the same settings also stay off in Desktop's terminal and for commands that start with `!`.

The rule has exceptions, in which some or all forwarding follows the user's SSH config. They include the three cases below.

**Jump hosts.** A jump host is a machine that the connection passes through on its way to the remote machine. At that machine, Desktop follows the user's `GSSAPIDelegateCredentials` setting. Remove the setting for the jump host unless you want it to apply there.

**A `ProxyCommand` that runs `ssh`.** The `ssh` that the command starts can forward what the user's SSH config sets for the host that it signs in to. Removing the settings for that host prevents this.

**Shared connections.** A shared connection is one set up with `ControlMaster` and `ControlPath`. On macOS or Linux, a Desktop terminal or `!` command that joins the user's shared `ssh` connection keeps what that connection forwards. Ending this takes two steps on the user's computer. First, remove from the SSH config the settings that turn forwarding on for that connection's host. Then close the connection:

```bash
ssh -O exit <host>
```

The command closes the shared connection together with everything that uses it.